**Q: Top level or nested? I'm writing a JSON schema for our Claude Messages API wrapper and need the placement and enum for `block_binding`.**

Nested. `block_binding` is an object inside the request's `thinking` object. Its field is spelled exactly `prefix_mismatch_behavior`, and the enum has two values, `"error"` and `"drop_block"`:

```json
{"thinking": {"type": "adaptive", "block_binding": {"prefix_mismatch_behavior": "error"}}}
```

The field controls what happens on models with preserved thinking (Claude Opus 5.5+, for instance) when a replayed thinking block no longer matches the conversation before it: `"error"` fails the request, and `"drop_block"` discards the affected reasoning. This is a beta feature, so have your wrapper also send `anthropic-beta: thinking-binding-controls-2026-08-01`. Without that header the field currently returns a 400.